**Which IAM role does a Claude Managed Agents session on Amazon Bedrock end up running as? I have a coordinator agent plus a few subagents, and I'm lost.**

Start with `execution_identity`, a field that Amazon Bedrock requires whenever you create an agent in the Claude Managed Agents beta. Java and PHP spell it `executionIdentity`, and C# and Go spell it `ExecutionIdentity`. It names the IAM role that the agent's sessions run as, unless a session names another role.

In your coordinator's session, the subagents run as that session's role. The roles named on the subagents' own agents are not the ones they use there. AWS's "Run your first agent on Amazon Bedrock AgentCore Runtime" page gives the field's format and sample requests.